All rules referencing a federation issuer reject token exchange once that issuer has been archived. In the Anthropic Terraform provider, this state shows up on the `anthropic_federation_issuer` resource as a value in the read-only `archived_at` attribute. To find out which actor did the archiving, look for a tagged ID with a `user_` or `svac_` prefix in the read-only `archived_by_actor_id` attribute.